Aisha manages Claude Desktop on third-party (3P) for a university through the Enterprise Admin Console. She wants staff-made skills checked for malicious content everywhere, with a different choice for one research group.

Skill scanning fits, and she can turn it on in three steps:

1. In **Organization settings**, go to the **Capabilities** page under **Desktop 3P**.
2. Under **General restrictions**, turn on the **Skill and plugin security scanning** switch.
3. Click **Save changes**.

For the research group, she uses the group's permission policy. It has the same switch, and its setting overrides the organization's setting for that group.

Staff don't need to restart anything, because changes take effect at the app's next configuration check, without a relaunch. With scanning on, the app refuses uploads outside its size and file type limits and changes some characters in what it accepts.